**Q: Every request shows two spans named `anthropic.messages.create`, one under the other. Am I calling Claude twice?**

No, those are two views of a single request. Look at the OpenTelemetry span kind on each. The upper span has kind CLIENT and comes from the anthropic SDK in your process, as its view of an outbound request. The lower span has the same name with kind SERVER and comes from the Claude API. It sits directly under the CLIENT span once it reaches your backend.

The SERVER span arrives through a destination (your backend's OTLP endpoint and auth header) registered in the Console, and it is available on the Claude API only. On Amazon Bedrock, Google Vertex AI and Microsoft Foundry, only the SDK spans are available. Both halves are in beta.